Hana is a computer science student building a homework helper as her first Claude API project. Her Python call already works with `model`, `messages` and `max_tokens`, but she wants a minimal example of making the assistant act as a patient tutor who holds answers back.

The feature for this is the system prompt, a plain string that gives Claude guidance on how to respond. The basic pattern has two steps: store the guidance in a variable, then hand it to `client.messages.create` as `system`.

```python
system_prompt = """
You are a patient math tutor.
Do not directly answer a student's questions.
Guide them to a solution step by step.
"""

client.messages.create(
    model=model,
    messages=messages,
    max_tokens=1000,
    system=system_prompt
)
```

The first line of the string sets a role, and Claude tries to respond as someone in that role would. The other two lines say what to avoid and what to do.